**Controlling whether a vault secret goes in the header or the body**

*I've used Claude Managed Agents vaults for a while, and I'd like a say in which part of the HTTP request gets my secret. Is that a setting under `networking`?*

The setting exists, but it is not nested under `networking`. On an `environment_variable` vault credential, `injection_location` is an optional sibling of `networking`, and both live inside `auth`. Its shape is `{header: bool, body: bool}`, and it controls where in the outbound request the real secret replaces the placeholder that the sandbox holds.

```json
"auth": {
  "type": "environment_variable",
  "secret_name": "NOTION_API_KEY",
  "secret_value": "ntn_your-secret-here",
  "networking": { "type": "limited", "allowed_hosts": ["api.notion.com"] },
  "injection_location": { "header": true, "body": false }
}
```

With these values, the key is substituted into request headers and never into request bodies.